Nirmal Mukhi, VP of AI Engineering at ASAPP, named security as a main benefit of the way ASAPP accesses Claude. In Anthropic's case study he said: "A key advantage of accessing Claude in Amazon Bedrock is the enhanced security. Our requests never traverse the public internet and are encrypted end-to-end. We can handle sensitive customer data without compromise, which is essential for our enterprise clients."